**Agent toolset plus Linear on one session, in Python**

Suppose a Claude Managed Agents session (beta) should have exactly the agent toolset and the Linear MCP server. The server is declared by URL under `mcp_servers`, and the `mcp_toolset` entry uses the same name, `linear`, in `mcp_server_name`. Any earlier tool or server that is not listed here is dropped. Once the session is `idle` and has no open workflow run, the Python method to call is `client.beta.sessions.update`.

```python
agent_config = {
    "tools": [
        {"type": "agent_toolset_20260401"},
        {"type": "mcp_toolset", "mcp_server_name": "linear"},
    ],
    "mcp_servers": [
        {"type": "url", "name": "linear", "url": "https://mcp.linear.app/sse"}
    ],
}

client.beta.sessions.update(session.id, agent=agent_config)
```